**Test plan: scope and reference figures for an effort evaluation**

**Purpose.** Measure how Claude's effort setting, which determines how many tokens Claude spends on a response, changes token use for our assistant.

**Platforms we may use.** Effort comparison is stable on the Claude API, on Microsoft Foundry, on three AWS options (Claude Platform on AWS, Amazon Bedrock, and Amazon Bedrock (bedrock-runtime)), and on Claude Models on Google Cloud in both its Anthropic managed and Google managed forms. It is eligible for ZDR (zero data retention), although restrictions apply to Covered Models.

**Models we may use.** The supported models are claude-fable-5-2, claude-fable-5-1, claude-fable-5; claude-mythos-5-2, claude-mythos-5-1, claude-mythos-5, claude-mythos-preview; claude-opus-5-6, claude-opus-5-5, claude-opus-5, claude-opus-4-8, claude-opus-4-7, claude-opus-4-6, claude-opus-4-5-20251101; claude-sonnet-5-6, claude-sonnet-5-5, claude-sonnet-5, claude-sonnet-4-6; and claude-haiku-5-5. Some of them do not offer every effort level.

**Reference figures.** Anthropic published ranges from three runs of one prompt on Claude Opus 5.5:

- At `low`, thinking took 14–16 tokens and output took 468–495.
- At `medium`, thinking took 77–97 tokens and output took 540–569.
- At `high`, thinking took 19–116 tokens and output took 450–578.
- At `xhigh`, thinking took 234–275 tokens and output took 655–722.
- At `max`, thinking took 2,958–6,427 tokens and output took 3,352–6,835.

**How the figures are used.** They serve as context, not as pass or fail thresholds. Counts depend on both the prompt and the model, so our own requests will land elsewhere, even on Claude Opus 5.5. The report for each model records our measured output and thinking tokens per level, and names any level skipped because the model lacks it.